**Being told to run `/login` when scheduling a task**

A prompt to sign in, worded `/schedule requires a claude.ai subscription. Run /login to sign in with your claude.ai account.`, appears in Claude Code when the session has no credential of any kind, API key included, and feature-flag fetching is on. Versions earlier than v2.1.268 handled the same signed-out state differently, showing the Claude for Enterprise message about migrating from API-key access that Console API key users see. Both responses come from `/schedule`, the CLI command for cloud scheduled tasks, which are in research preview.